# Glossary: thinking-binding terms in the Claude API

These entries cover the beta controls used when thinking blocks are sent back to a Claude model with preserved thinking, particularly after compaction has summarized part of the conversation.

**Prefix check.** The test that models with preserved thinking, such as Claude Fable 5.1, apply to earlier thinking blocks, comparing them with the conversation that produced them.

**Kept turn.** A turn that follows the compaction block.

**`block_binding`.** An object inside the `thinking` parameter. It is spelled `blockBinding` in the Java and PHP SDKs and `BlockBinding` in the C# and Go SDKs. On Claude Sonnet 5.5 and Claude Haiku 5.5 it works only with `thinking: {"type": "adaptive"}`. Using a different thinking setting on those two models leaves two options: satisfy every condition for kept thinking, or take the `thinking` and `redacted_thinking` blocks out of the kept turns.

**`prefix_mismatch_behavior`.** The field within `block_binding` that can be set to `"error"` or `"drop_block"`. Java and PHP call it `prefixMismatchBehavior`; C# and Go call it `PrefixMismatchBehavior`. It needs the `thinking-binding-controls-2026-08-01` beta header.

**`input_transformations`.** A response array, named `inputTransformations` in Java and PHP and `InputTransformations` in C# and Go. Under `"drop_block"`, it lists every thinking block that was dropped.

**`prefix_binding_mismatch`.** The `reason` value on those entries. When an entry's `path` sits within a kept turn, some condition for kept thinking was unmet for that turn.

**"Bound to a different conversation."** The statement in the 400 error returned under `"error"` when a thinking block fails the prefix check. The first thing in the message is the path of the earliest block that failed.

Python uses the snake_case spellings given in the headwords.